Sofia, a new analyst, opens the Claude Code setup wizard for Amazon Bedrock with `/setup-bedrock` and picks **Use credentials already in my environment**. The wizard shows the models as `unreachable`, yet her actual prompts get answers. Her office uses a TLS-inspecting proxy whose root certificate sits only in the operating system's store, and she runs v2.1.260.

Her version explains the mismatch. Before Claude Code v2.1.261, the credential lookup behind the wizard's model checks with that option still trusted only the runtime's default certificate store. Behind a proxy like hers, the affected requests failed with `unable to get local issuer certificate`, or the wizard marked models `unreachable`, while inference requests succeeded.

The fix is to update to v2.1.261 or later. There, a corporate root certificate in the OS trust store or the `NODE_EXTRA_CA_CERTS` bundle needs no Amazon Bedrock-specific setup for these requests.